A chief operating officer is planning a leadership offsite. So many tasks could be handed to AI that his team cannot agree on a starting point, and he wants a prompt that breaks old assumptions.

Canto ran an exercise for this purpose, CEO Wain Kellum says in Anthropic's customer story on Canto's work with Claude. The team assumed it had bought only the customers and the ARR (annual recurring revenue) they generate, nothing else. It then asked what it would build if it had designed the business for an agentic operating platform from day one.

According to Kellum, the exercise produced a long list of things to build. It also showed that Canto could run a very different operating model and had skill gaps to close. Some agents were built by individuals and some at the functional level, while the AI Ops team went deep on the biggest bets.